Saving the encryption settings for a ski-resort trip planner produces an error, and its developer wonders whether she skipped a test button somewhere earlier. She didn't. The planner runs on Claude Platform on AWS and uses a customer-managed encryption key (CMEK), meaning a key that the company keeps in its own AWS KMS account. Claude Platform on AWS has no **Verify** step, so attaching the key to a workspace is the first moment at which a problem with it becomes visible.

The failed attach is therefore her test result. She works through the likely causes: the key policy, the key's state and location, and her own permissions on the key. Once she has corrected the fault, she clicks **Save** again to retry the attach.